Nadia builds a reporting tool that makes several calls to Claude per job. She wants the later calls to use the same working environment as the first, and she wants particular skills loaded into it.

The `container` parameter of the beta Messages API (`POST /v1/messages`) is a container identifier for reuse across requests. It comes in two forms. The short form is a plain string:

```json
"container": "<container id>"
```

The object form has an optional `id` and an optional `skills` list naming the skills to load in the container:

```json
"container": {"id": "<container id>"}
```

Because Nadia needs skills, she uses the object form and adds her `skills` array beside `id`. The list holds at most 20 entries, so she selects the skills relevant to each job.